A neuroscientist studying brain tissue worries that one cutoff for all cells would either discard good nerve cells or let poor cells of other types through. An example in the single-cell-rna-qc skill, part of Anthropic's Bio-Research plugin, applies different thresholds to different subsets. It assumes that `cell_type` metadata already exists in `adata.obs`. Because neurons tolerate a higher mitochondrial percentage (MT%), the example sets the `pct_counts_mt` cutoff at 15 for neurons and at a stricter 8 for other cells:

```python
adata = ad.read_h5ad('input.h5ad')
calculate_qc_metrics(adata, inplace=True)

neurons = adata.obs['cell_type'] == 'neuron'
other_cells = ~neurons

neuron_qc = apply_hard_threshold(adata[neurons], 'pct_counts_mt', 15, operator='>')
other_qc = apply_hard_threshold(adata[other_cells], 'pct_counts_mt', 8, operator='>')
```

Each call to `apply_hard_threshold`, a function in `qc_core.py` for hard cutoffs, returns a boolean mask for its own subset. The example ends with those two masks.